A cloud engineer, Hiroshi, is setting up Claude Code to reach Claude through his company's AWS account on Bedrock. It stops with "Could not load credentials", and he starts searching for a credential file specific to Claude Code.

His ordinary AWS troubleshooting is what applies. Claude Code uses the standard provider SDKs for Bedrock and Vertex, so this error is fixed the same way as for any AWS or GCP command-line tool. For Bedrock, there are two things to confirm. The first is that this command works in his shell:

```bash
aws sts get-caller-identity
```

The second is the `AWS_REGION` environment variable. It has to be set, and it has to name a region where the model he wants to use is enabled. If either check fails, Hiroshi corrects it as he would for any other AWS CLI tool.